**My long-running multiagent session has lots of subagents that finished ages ago. Those don't count against any thread cap, do they?**

They do count until you archive them. A Claude Managed Agents (beta) multiagent session allows at most 25 child threads, where a thread is the context-isolated event stream in which one spawned subagent runs, and idle threads are included in that total. Threads are persistent: the coordinator can send a follow-up to an earlier subagent, which still has its prior turns. If a long session needs more than 25, archive the threads whose work is finished. This cap is separate from the roster limit of 20 entries, since one rostered agent can be spawned many times.